Building an onboarding checklist for a radio network's podcast-summary team, a developer tries to fetch the team's groups and roles. Her first credential returns 403. A colleague's credential, which has the right permissions, returns 400.

The team's Claude Console organization is linked to a Claude Enterprise parent and has Enterprise Frontier Safeguards, but the parent organization's Compliance API is off. In that state, Compliance API endpoints such as those for users, groups, roles, chats, files and projects return an error.

The status depends on the key. A Console Admin API key gets a 403, because it can't carry those endpoints' scopes. A key with the right scopes gets the 400 error "Compliance API not enabled". Changing keys only changes which error appears while the parent's API stays off. `GET /v1/compliance/activities` does work, with a credential restricted to the team's organization.